**Code review: an allowlist rule for Security posture attestations**

A teammate proposed this rule for our SIEM (security information and event management system), which stores Security posture activities from the Claude Platform Compliance API Activity Feed. The goal is an alert whenever someone who does not manage attestations touches one.

```sql
type == "org_security_control_attestation_updated"
AND actor.type == "user_actor"
AND NOT (actor.email_address IN allowed_emails)
```

**Key the list on the user ID.** The `actor.email_address` field holds the address the person had when the activity was recorded. Store `user_id` values in the SIEM instead, in a list of our own such as `allowed_user_ids`, and compare them with `actor.user_id`.

**Widen the actors that fire.** The draft sees only a `user_actor`. The rule should fire for any actor other than a listed `user_actor` or a `system_actor`.

**Use `actor.type` for automatic changes.** Exclude them with `actor.type != "system_actor"`. Please do not match on the value of `actor.service`, because new values can appear in these fields. For the same reason, add no filter that discards unlisted `control`, `action`, or `status` values; a new `action` value can record an acceptance.

The revised rule alerts when an attestation is recorded, changed, saved again, or cleared by an unlisted editor:

```sql
type == "org_security_control_attestation_updated"
AND actor.type != "system_actor"
AND NOT (actor.type == "user_actor" AND actor.user_id IN allowed_user_ids)
```

**Test before merging.** Ask a person who can attest, and who is off the list, to attest to a control and then clear it. Pick a control with no attestation whose result no one relies on, since the attestation can alter that result until cleared. Expect a wait, as both activities can take a while to reach the Activity Feed.